**Q: I'm new to the CLI chatbot from Claude Academy's "Claude with Amazon Bedrock" course. How do I point it at one particular document, and how do I see which ones exist?**

Use a mention, written with the `@doc_name` syntax. When you type `@` in a prompt, the chatbot lists the available documents, such as deposition.md, design.md, financials.md, outlook.md, plan.md and spec.md, and each one is labeled "Resource". A prompt that mentions a document could look like this:

```
What does @plan.md cover?
```

Mentions are one feature of this Model Context Protocol (MCP) project. Commands are another, and they use a slash, as in `/command_name`.